**Spelling of `reason` under `ce-plugins-2026-09-01`**

`ce-plugins-2026-09-01` is a beta that changes how the Plugins API spells the `reason` values of an `errored` content scan. A request that sends it gets hyphens where the values otherwise have underscores:

| Underscore form | With the beta |
| --- | --- |
| `scan_invalid_archive` | `scan-invalid-archive` |
| `scan_did_not_finish` | `scan-did-not-finish` |
| `scan_unavailable` | `scan-unavailable` |

The meanings and the remedies are the same in both spellings.